**I wrote my own verifier for the Claude Access Transparency log. It expects exactly one signature line and parses every key the API lists. What breaks in 2027?**

Both behaviors need fixing before February 5, 2027. From that date, checkpoints (signed statements committing to the log's entries) in this beta Compliance API feature carry two signatures, one ECDSA and one ML-DSA-65.

First, your verifier must accept a checkpoint that has more than one signature line. Second, when it walks the `log_keys` array from `GET /v1/compliance/transparency_log/keys`, it must look at each key's `algorithm` and skip an unsupported one before it tries to parse that key's `verifier_key` string. The order matters: test `algorithm`, such as `ml_dsa_65`, first and parse afterward.